**Worked example: two workspaces with `ant` CLI profiles**

A developer uses the `ant` CLI to call the Claude API from a laptop and needs resources in two workspaces. In `ant`, each sign-in is saved under a profile, and the active profile is the one used whenever a command names none.

She begins with a plain sign-in:

```bash
ant auth login
```

No profile is named, so the sign-in goes to the active one, which is `default` until another is made active. Because this is the profile's first sign-in, the browser asks for a workspace. Had she belonged to more than one Claude Console organization, it would have asked for the organization first. The CLI writes `credentials/default.json` and, this first time, `configs/default.json`.

Her token is scoped to that workspace, so resources in the second workspace can't be seen. Repeating the same login wouldn't help, since `default` retains its organization and workspace. She could edit those settings and sign in again, but she prefers a second profile:

```bash
ant auth login --profile work --workspace-id wrkspc_01...
```

The `work` profile didn't exist, so the sign-in creates it, and `--workspace-id` bypasses the workspace picker. Naming the profile also makes `work` active, as naming it through `ANTHROPIC_PROFILE` for the sign-in would have done. She checks for the asterisk that marks the active profile, then goes back:

```bash
ant profile list
ant profile activate default
```

Later she runs `ant auth logout`. That deletes the stored credentials of the active profile, `default`, while its organization and workspace remain. Running `ant auth logout --all` would instead revoke the tokens on the server and remove every profile and credential, settings included.